**"Providers" in Anthropic's Consumer Terms of Service**

"Providers" is a defined term in Anthropic's Consumer Terms of Service. In the update that took effect on April 15, 2024, Anthropic revised its definition to include four kinds of parties: Anthropic's affiliates, its licensors, its distributors, and its service providers. The revised definition was one of the four key changes that Anthropic highlighted for that update.